**Q: I exported the Egress list from Claude Desktop on 3P and sent it to networking. That's complete, right?**

Not necessarily. The **Egress** section of the in-app configuration window in Claude Desktop on third-party (3P) computes its list from your settings, but you add hosts for any of these that apply to your devices:

* Optional features, including hosts that the **Egress** list can leave out
* In-app AWS sign-in
* An AWS profile that uses IAM Identity Center
* A credential helper, meaning the hosts that the script calls
* The Enterprise Admin Console's required hosts
* Security updates for the virtual machine of tasks
* Certificate checks on Windows devices
* Earlier versions of Claude Desktop, which involve the Sentry hosts and the earlier update hosts and ports

Check each item against your fleet and send networking the additions.